# Review of a draft Slack post announcing Claude Code

An admin drafted this post for the team's `#claude-code` channel:

> Claude Code is here. It only works in the terminal, and you will need to configure it before starting. Try it on anything you like.

**Comment 1: the terminal claim is wrong.** Claude Code has a VS Code extension and a JetBrains plugin, and each brings the same features into the editor.

**Comment 2: nothing has to be configured first.** A developer either signs in to Claude Desktop and opens the Code tab, or installs the CLI (command-line interface) and runs `claude` in any repo. Running `/init` once completes the setup.

**Comment 3: "anything you like" gives no starting point.** Suggest a bug that the developer has been postponing because it is tedious, and supply a prompt: "the test in [file] is flaky — figure out why."

**Comment 4: add a learning link.** "Claude Code in Action" is a free course at anthropic.skilljar.com/claude-code-in-action.

**Comment 5: reuse prepared material, then verify it.** Part 3 of Anthropic's Claude Code communications kit is a quick reference for rollout admins, with one-line Slack answers to common questions, prompt templates and a links directory. Because Claude Code ships frequently, confirm version-specific details at code.claude.com/docs before posting.

Revised draft:

> Claude Code is here, in Claude Desktop's Code tab, the terminal, VS Code and JetBrains. There is no upfront configuration: sign in to Claude Desktop or run `claude` in your repo, then run `/init` once. Start with a tedious bug, such as a flaky test. Free course: anthropic.skilljar.com/claude-code-in-action